**Case study: a reading plan for moving from Claude Mythos 5 to Claude Mythos 5.2**

An engineer maintains a code-editing agent that runs on Claude Mythos 5 and is asked to scope a move to Claude Mythos 5.2. She builds a reading plan from four Claude Platform documentation pages, three of which have Fable in the title.

For the starting point she opens "Introducing Claude Fable 5" at `https://platform.claude.com/docs/en/about-claude/models/introducing-claude-fable-5.md`. Claude Mythos 5 shares this page with Claude Fable 5, and it sets out capabilities, API changes and availability stages for the two.

For the destination she opens "What's New in Claude Fable 5.2" at `https://platform.claude.com/docs/en/models/fable-5-2/whats-new-fable-5-2.md`. It documents Claude Fable 5.2 and Claude Mythos 5.2 alike, so it is where she reads about the newer model's capabilities, API changes and availability.

Next comes the Migration Guide at `https://platform.claude.com/docs/en/about-claude/models/migration-guide.md`. It points to a separate guide per model, and the right choice is the target model's guide. She therefore looks through the list for Claude Mythos 5.2, the model she is adopting, and not for Claude Mythos 5.

Her agent's prompts and harness predate Claude Mythos 5.2, so the last stop is "Prompting Claude Fable 5.2" at `https://platform.claude.com/docs/en/build-with-claude/prompt-engineering/prompting-claude-fable-5-2.md`, which also covers both 5.2 models. It advises on instructions and harnesses written for earlier models. Approvals, code ownership, subagents and progress updates are the topics closest to her agent, and the page has prompt text and advice on effort, early stopping, built-up caution, and reports and refusals too. Because it gives an order for applying the advice, she adopts that order for her task list.